Dana looks after an open-source charting library with a dozen open pull requests, some from outside contributors' forks. She has just merged the removal of `mode: observe` and needs the old results refreshed.

Claude Approvals, the GitHub check that reports who still has to approve, is rerun by comment. Dana waits five minutes after the merge. Then she finds each open pull request whose check title begins with **(observe mode)** or **Observe mode ended** and posts:

```text
@claude approvals rerun
```

Fork pull requests take extra care. For those, she reads the change first and adds the full SHA of the latest commit to her comment. Until a pull request has been rerun, it can keep a check that GitHub counts as passing, so she leaves it out of the merge queue.